A sailing school is planning a study buddy that reads course handouts, accepts new ground rules once a student switches to exam practice, and shrinks long conversations into a summary. The developer must choose between Converse and InvokeModel, the two APIs on Amazon Bedrock's `bedrock-runtime` endpoint, before writing any Claude calls.

The handouts don't decide it, because PDF support is available through both the Converse API and the InvokeModel API. The other two needs do. Mid-conversation system messages, which add system instructions partway through a chat, are offered through InvokeModel on select models, and Claude Sonnet 5 is not among them. Compaction on demand, a beta that returns a summary in a `compaction` content block, must be called through InvokeModel and not Converse, again on supported models only.

InvokeModel covers all three features, provided the chosen model supports the latter two.